An embedded systems engineer wants everything Claude Code does, including file edits, MCP servers, and hooks, to happen inside a box separate from her everyday desktop. She is deciding how much setup to take on.

Three options she manages herself put the entire Claude Code process inside the isolation boundary, so file tools, MCP servers, and hooks are restricted as well as shell commands. A dev container isolates the full development environment, requires Docker, and takes medium effort. A custom container isolates the same thing, also requires Docker, and takes medium to high effort. A virtual machine goes further and isolates a full operating system; it needs no Docker, but setup effort is high.

If Docker is already on her machine, the dev container is the lightest of the three. If she wants a whole separate operating system, the VM is the choice.